**Q: Does Reply.io MCP for Claude touch sending infrastructure and settings, or just campaigns?**

It handles settings too. On the sending side, Reply.io MCP for Claude lets you manage mailboxes, warm-up, signatures, sending limits and domain blacklists. Beyond that, you can set up automation triggers, tasks, call settings and CRM integrations. These capabilities sit alongside the plugin's sequence and contact features, so a request such as adjusting a sending limit or adding a domain to a blacklist can go to Claude through your connected Reply.io account.